**Q: Putting migration reminders on our team calendar. Which of the latest Claude models could be retired first?**

Claude Haiku 5.5 has the earliest possible date. Anthropic's retirement commitments for the latest models are:

- Claude Haiku 5.5: not sooner than October 7, 2027
- Claude Fable 5.2: not sooner than November 9, 2027
- Claude Opus 5.6 and Claude Sonnet 5.6: not sooner than December 21, 2027

Each date is the earliest point at which retirement could happen, not a scheduled shutdown. The commitment also covers only the platforms that Anthropic operates. Partner-operated platforms set their own dates, so a workload running on one of them needs its reminder based on that partner's schedule.